**HTTP 200 does not mean a clean Plugin scan**

A deployment script that checks only for HTTP 200 after uploading Plugin files would miss a content scan warning. In the Claude API's Plugins API, which Claude Enterprise organizations use (Claude Console organizations and those with HIPAA readiness enabled cannot), a successful upload can come back with the assessment `warn`. One sample 200 response pairs that assessment with the reason `credential_exposure`. To catch it, the script reads `assessment` and `reason` inside the `content_scan` object of the PluginVersion that Create Plugin Version returns, and allows for null on unscanned versions.